**Marketplace operator and administrator: the two roles behind plugin suggestions**

Plugin relevance suggestions in Claude Code, which recommend a plugin when a session matches signals defined for it, depend on two roles. The marketplace operator writes the `relevance` entries in `marketplace.json`, stating when each plugin fits a user's work. The administrator then allowlists that marketplace in managed settings. Both steps are needed: in the terminal, a marketplace produces no suggestions for users until the administrator has allowlisted it, even when the operator's entries are already in place.